`InMeetingAICompanionController` is the controller for Zoom AI Companion features in embedded meetings built with Zoom's native Meeting SDKs for Android, iOS and Desktop. The partner-built Zoom plugin (anthropics/knowledge-work-plugins) shows it on Android, where it is reached through the in-meeting service. There, `isAICompanionEnabled()` returns a boolean status and `getAvailableFeatures()` returns an `AICompanionFeature[]`.

```java
InMeetingAICompanionController aiController = 
    ZoomSDK.getInstance().getInMeetingService().getInMeetingAICompanionController();

boolean isEnabled = aiController.isAICompanionEnabled();

AICompanionFeature[] features = aiController.getAvailableFeatures();
```